Unified Claude, Anthropic's beta that joins chat and Cowork in one place, has an extra access control on Enterprise plans. Besides the organization-wide setting that an Owner or Primary Owner turns on in Organization settings > Capabilities, access can also be set for custom roles. That role-level control is found in Organization settings > Roles. Anthropic described it in the October 8, 2026 announcement of the beta.